To have an agent self-evaluate and iterate until a deliverable passes a rubric, a developer defines an outcome, and the place to do so is the Managed Agents API on Claude Platform. Model choice does not narrow the feature: any model that Managed Agents supports can run an outcome-oriented session, whether it is `claude-opus-4-8` or `claude-haiku-5-5`. The API that carries the feature is listed as beta, so a team adopting outcomes is building on a beta interface.